**When a model disappears in the middle of a session**

Suppose an administrator disables your model in Model Garden while you are working, or your region doesn't serve it. Google Cloud's Agent Platform (formerly Vertex AI) then rejects the request, and Claude Code responds by changing the session to a different model. The replacement is your own configured fallback if you set up a fallback model chain. Absent a chain, exceptions exist: a session running a pinned model, for one, gets a failed request. The notice Claude Code shows for an automatic change opens with `Switched to <fallback> because <model> is not available`.